**Practice problems: role changes in a Claude Enterprise organization**

These problems concern `POST /v1/organizations/users/{user_id}`, the Admin API endpoint that changes a Claude Enterprise member's organization role. Predict each outcome before reading the answer.

**1.** A script tries to promote a standard member to `membership_admin`.
*Answer:* The request returns 400. The endpoint accepts only `user` and `managed`. The administrative roles (`owner`, `membership_admin` and `primary_owner`) are assigned in claude.ai organization settings.

**2.** The script tries to set an `owner` to `user`.
*Answer:* This is also a 400. Although `user` is assignable, a member who holds an administrative role can't be changed through the endpoint.

**3.** A key holding only `write:members` is meant to run this Python SDK call:

```python
client = anthropic.Anthropic()
client.organization.users.update("user_01AbCdEfGhIjKlMnOpQrSt", role="managed")
```

*Answer:* The key falls short. A `managed` member gets permissions from the custom roles attached to their groups, so assigning it takes `write:rbac_groups` in addition to `write:members`. The same key would be enough for `role="user"`.

**4.** The key has both scopes, the target is an ordinary `user`, and the organization uses advanced SCIM provisioning.
*Answer:* The update returns 400, as it does whenever the identity provider manages roles through advanced SSO or advanced SCIM provisioning. A parallel rule covers removal: when the identity provider manages membership (SCIM), removals return 400 and can be done only there.

**5.** A request names `Jane+Hiring@example.com`, but the member is `jane@example.com`. Does `client.organization.users.list(email=...)` find her ID?
*Answer:* Yes, given `read:members`. The filter disregards case and tolerates common variants of one address.